**Q: Is there a trademark plugin for Claude? I thought I saw something from Clarivate.**

Yes. Clarivate IPOne CompuMark Trademarks is a plugin listed in the Claude marketplace on claude.com, and its page has an "Add to Claude" button for adding it. The tagline on the listing reads "Trusted Trademark Intelligence from Clarivate CompuMark." The listing's description calls the server behind the plugin "Clarivate IPOne CompuMark Trademark MCP" and presents it as a way for teams to search, review, and validate trademarks across global trademark registers. The listing's address on claude.com is https://claude.com/marketplace/plugins/clarivate-compumark.